**Odd one: my self-hosted Claude Managed Agents session is told about a memory store in its system prompt, yet the files never show up. Our TypeScript worker has `memorySyncIntervalMs: null`. Related?**

That setting is the cause. On `EnvironmentWorker`, `null` doesn't mean "use the default" or "download once". It disables memory support entirely, so stores are neither downloaded nor synced. A session with stores attached then runs without them, although its system prompt still describes them. The equivalents are `memory_sync_interval=None` in Python and a negative `MemorySyncInterval` duration in Go.

Remove the option to get the 15 s default, or pick an interval of at least 5 s:

```ts
new EnvironmentWorker({ client, environmentId, environmentKey, workdir: "/workspace", memorySyncIntervalMs: 10_000 })
```

Reserve the disabled setting for workers whose sessions never attach memory stores.